Cancel requests for an MCP Task, a long-running MCP call in a Claude Managed Agents (beta) session with async tools, reach the MCP server in some cases only. Anthropic's server normally checks the task's status until it ends, but it can close the call with an error result instead, and the work might still complete on the MCP server. A cancel request goes out when Anthropic's server ends the script, such as at an interrupt, or when the task asks for input, which a session can't give. None goes out at the call's time limit, after a rejected status check, or when status checks keep failing.